Designed binders have turned out dimeric by SEC-MALS, which is the reason to co-fold two copies of each design and flag any confident homodimer, above all one burying the binding face. A related question is whether the binder takes its designed shape with no target present: folded alone, it should reach pLDDT > 80 and lie within ≲ 1–2 Å RMSD of the designed monomer (BindCraft's filter is ≤ 3.5 Å bound-vs-unbound), and designs that fold on binding get an explicit flag. In Anthropic's binder-gauntlet skill these are check A8 (self-association) and check A2 (monomer refold).